`methods` holds a Claude Tag domain entry's methods in the Activity Feed's proxy rule events, `ccr_agent_proxy_rule_created` and `ccr_agent_proxy_rule_updated`. The field is empty when the entry matches all methods. It's also empty, whatever the change was, if the organization uses a customer-managed encryption key or couldn't be checked for one; the event then keeps its IDs but leaves out details such as `hosts` too. The Claude Tag API is available in beta to Claude Enterprise organizations and no others.